**Supervisor restarts after an unexpected exit**

The Claude Code supervisor, the service that hosts background sessions, can restart a session's process if it exits unexpectedly while the supervisor is running. One case is excluded: if you backgrounded the session with `←` or `/background` and then `kill` it, the supervisor doesn't restart it. For a manual restart, select the session's row in agent view (`claude agents`) and press `Enter`. Agent view is in research preview, and its shortcuts may change.